**Who launched this command?**

Beatriz debugs a test-automation agent built on the TypeScript Agent SDK. A dozen shell commands are running, and she wants each listed beneath the helper that started it. In Agent SDK v0.3.292 or later, `parent_task_id` on the `task_started` message (`SDKTaskStartedMessage`) holds the `task_id` of the launching subagent. Claude Code sets it on subagent, Bash and Monitor tasks.

The field is missing in three cases: the main thread launched the task, Claude Code no longer tracks the parent task, or the launcher was a teammate or an agent inside a workflow. A parent can also be a foreground task or one that already ended, so an ID her app doesn't recognize should count as no parent.

```typescript
if (message.type === "system" && message.subtype === "task_started") {
  const id = message.parent_task_id;
  const parent = id !== undefined && known.has(id) ? id : null;
  known.set(message.task_id, parent);
}
```